**What MCP Server Cards enable without primitives**

MCP Server Cards are static metadata documents that describe remote Model Context Protocol (MCP) servers before connection, and they leave out primitives (tools, resources and prompts). According to SEP-2127, created on 2026-01-21, cards in this form already support four use cases: autoconfiguration, domain-level discovery, reduced-latency metadata retrieval, and registry integration. The proposal, now Final and preserved as a record of the accepted design, leaves room for primitives in a future revision, once the ecosystem has mechanisms to advertise them safely.